**Which kinds of tasks gain the most from Claude's thinking feature, and what's the mechanism?**

Multi-step ones. Debugging, analysis and agent work benefit most from thinking on Claude Platform.

The reason lies in how text is generated. Claude writes one token at a time, a token being a word or a piece of a word. Without thinking, the opening words of the response are already the answer, which leaves Claude no space to try out an idea or notice a mistake first. Thinking supplies that space, much as scratch paper does for a person: Claude works the problem through, keeps that work apart from the answer, and writes the answer afterward.